**tau2-bench's `results.json`**

`results.json` holds the raw results of a tau2-bench run and is written to `data/simulations/<timestamp>_.../results.json`. The command `tau2 view` browses those results interactively. Each entry of the file's `simulations` list has its reward at `reward_info.reward` and may carry a `termination_reason`. The τ-bench setup guide of Anthropic's "Picking the Right Model" workshop reads both from the newest file:

```bash
python3 -c "import json,glob; p=sorted(glob.glob('data/simulations/*/results.json'))[-1]; d=json.load(open(p)); s=d['simulations'][0]; print('file:', p); print('reward:', s['reward_info']['reward']); print('termination:', s.get('termination_reason'))"
```